**Auto mode in Claude Code**

Auto mode is a Claude Code permission mode in which Claude works without routine permission prompts. In the background, a classifier checks most actions, though not necessarily all of them. The classifier is targeted at blocking actions that are irreversible, destructive, or aimed outside the user's environment. When something is blocked, Claude usually finds a safer approach or asks the user for the go-ahead.